**Which Terraform resources exist for Claude Tag?**

The Anthropic Terraform provider has three:

- `anthropic_beta_claude_tag_slack_channel` covers a Slack channel's setup, its settings, and its removal.
- `anthropic_beta_claude_tag_slack_workspace` covers the settings of a Slack workspace.
- `anthropic_beta_claude_tag_bundle_target` manages a Bundle target, which is the attachment of a Bundle to a channel or a workspace.

Notice the difference in scope between the first two. The channel resource handles setup and removal as well as settings, while the workspace resource handles settings. All three rely on the Claude Tag API, which is in beta and limited to Claude Enterprise organizations.